Workload Identity Federation, abbreviated WIF, is a method of authenticating to the Claude API that does not rely on static keys. It replaces long-lived API keys with short-lived tokens, and those tokens come from the user's own identity provider. Anthropic's changelog lists the feature under the API account type.